A home-renovation advice bot on the Claude API should decline to walk people through gas-line work, call a materials calculator for quantities, and hand warranty disputes to staff. The developer wrote test cases for each trigger and tuned the prompt until all passed. Nothing in the suite would notice the bot declining a paint question.

One-sided evals produce one-sided optimisation: tuning against cases that only reward a behavior gives no reason ever to hold it back. This applies to refusals, tool use and escalation just as it does to search, so each of those behaviors needs cases in both directions.

For this bot that means three pairs. Gas-line requests to refuse sit beside paint questions to answer. Tile-quantity questions that need the calculator sit beside color advice that does not. Warranty disputes to escalate sit beside store-hours questions that the bot should handle itself.